**Comparing two models for our Claude app. Reference answers came from one of them. Fix?**

Change the grading or check the references. Matching outputs against gold answers that one contender produced rewards imitation of that contender, so say so openly and choose one of these:

- **A rubric**, which grades each output against stated criteria.
- **A pairwise judge**, which compares two outputs with each other.
- **Human verification first**, where a person checks a sample of the gold outputs before reference-match scoring is relied on.

This comes up especially in migrations, when the reference answers were derived from the incumbent model that the app runs on today.